On Monday, the maintainer of a crossword-building app deleted an old `place_word` function and shipped a replacement. The old function had its arguments enforced against a schema, and the maintainer wonders whether a copy of that definition lingers on the API side and whether it needs cleaning up later in the month.

The old function used strict tool use, the `strict: true` setting on a tool definition. For such tools, the Claude API compiles `input_schema` and keeps the compiled schema in a cache that is separate from message content. The stay is temporary: up to 24 hours, counted from the schema's last use, not its first. A `place_word` schema last sent on Monday at noon is cached until Tuesday at noon at the latest, provided that no further request uses it.